Omar, a systems administrator at a regional bank, has set up a connector whose server checks device certificates. The connection test succeeded, and he is ready to announce the rollout.

A passing test isn't enough here. For a managed MCP server that uses a TLS client certificate (mutual TLS) in Claude Desktop on 3P, the **Test this connection** button in the in-app configuration window can pass either way: whether the server refuses connections that have no certificate or accepts them. The difference matters, because a server that accepts such connections receives tool calls without a certificate. The server should reject the TLS handshake or answer HTTP 403 when none is presented.

Omar should add a second check. In Claude Desktop he opens **Plugins > Your plugins > Show all** and confirms that the server connects there.